The older the starting model, the longer the list of named headers to delete from Messages API requests bound for Claude Opus 5.6. Code from Claude Opus 4.6 or 4.7 removes whatever beta header it sends for the 1M token context window, which Claude Opus 5.6 provides in full by default. Claude Opus 4.5 code has two to delete: `effort-2025-11-24` and `interleaved-thinking-2025-05-14`. Claude Opus 4.1 code has three: `output-128k-2025-02-19`, `token-efficient-tools-2025-02-19`, and `interleaved-thinking-2025-05-14`.